**Who can manage Claude's Slack settings through an API**

A team that wants to change Claude's Slack channel or workspace settings programmatically has to belong to a Claude Enterprise organization, since no other kind of organization has access. The feature is still a beta, identified by the header value `experimental-claude-tag-2026-10-21`. Its name is the Claude Tag API, and teams reach it either directly or through the Claude Tag resources in Anthropic's Terraform provider.